**Q: If we miss just one eligibility item on a solicitation, are we out?**

Yes, according to the go/no-go reference in the grant-rfp-writer skill of Anthropic's Small Business plugin. It treats eligibility items as hard stops, and any single miss ends the bid. The items it lists are:

- **Entity type:** nonprofit, for-profit, government, educational or tribal.
- **Registration status:** SAM.gov active and unexpired, UEI issued, state charity registration current.
- **Certification requirements:** whether the work is set aside for 8(a), HUBZone, WOSB, SDVOSB or small business.
- **Size standard:** under the threshold for the stated NAICS, by the stated measure.
- **Geography:** limits on place of performance, service area or state of incorporation.
- **Prior award status:** some programs exclude current or recent grantees.